**Searched `state.json` for the pass rate that my hillclimb `report.html` displays and found nothing. Where is that number kept?**

Nowhere, because it is calculated on the spot. The hillclimb renderer (the part of the `claude-api` skill's eval tooling that turns `state.json` into `report.html`) computes every aggregate in the UI from `examples[].results` at render time. That field maps each variant id to its list of per-rep results, and each result holds the `scores` by metric id.

A figure in the form `% (n/N)` therefore always matches the rows listed on screen. Narrow the view with a split filter such as `test`, or with a tag filter, and the percentage and both counts describe only the rows that remain. To trace a surprising aggregate, inspect the `scores` of those visible examples.